Prompt injection, tool poisoning, and data leakage are the threats covered by one topic in the Anthropic and Google Cloud webinar "Claude on Google Cloud: Monitoring and Securing Agents at Scale." The webinar's description names a tool whose design purpose is detecting and blocking these three at runtime. That tool is Model Armor, and the wording is that it "is designed to detect and block" them.